In a crowded study channel on Discord, a teaching assistant notices that the bot's long answers arrive in several pieces and only the opening piece is attached to the student's question. She wants every piece tied to it.

That pattern is the default of `replyToMode` in the Claude Code Discord plugin from Anthropic's claude-plugins-official repository. The setting controls threading when a long response is split into chunks, and it has three values. With `first`, the default, only the first chunk is threaded under the inbound message. With `all`, every chunk is threaded. With `off`, all chunks are sent as standalone messages.

Her fix uses the `/discord:access set <key> <value>` command:

```
/discord:access set replyToMode all
```